**Q: We'd like to try running Claude Managed Agents on our own servers. Who do we ask, and is approval per person?**

Ask your Anthropic account team, which handles requests for access to self-hosted Claude Managed Agents, the setup in which you run the server, its database, and the sandboxes.

Access is held by a Claude Console organization. If you belong to an organization that already has it, sign in to the Claude Console at https://platform.claude.com and switch to that organization. The switch matters for people who are members of several organizations, because the one with access has to be the one selected. If none of your organizations has access yet, the request to the account team comes first.